**Financial-year dates for MYOB in tax-season-organizer**

When MYOB is the ledger, the tax-season-organizer skill in Anthropic's Small Business plugin tells Claude to resolve the business's financial-year dates once, before pulling the profit and loss statement, and then reuse them. Any reference to "last quarter" or "FYTD" means the financial year, not the calendar year, unless the owner says otherwise. If the financial year differs from the calendar year, the output must say which basis the estimate is on, because the accountant needs that stated.